**Q: Do the log handler and the progress handler both get passed to `ClientSession` in the Python MCP SDK?**

No, they are registered in different places. In a client built with the Python SDK for the Model Context Protocol (MCP), the logging callback, the function that handles log messages from the server, is supplied when the client session is created:

```python
ClientSession(read, write, logging_callback=logging_callback)
```

The progress callback, which handles progress updates, is supplied on each individual tool call instead:

```python
await session.call_tool(
    name="add",
    arguments={"a": 1, "b": 3},
    progress_callback=print_progress_callback,
)
```

So `logging_callback` belongs to the session and `progress_callback` belongs to `call_tool`. This split gives the client flexibility to handle the two types of notification in whatever way suits each one.